**Client-side rolling buffer**

A client-side rolling buffer is application code that decides what stays in an agent's message history on the Claude API, and when. It gives finer control than server-side context editing or compaction. Context editing swaps a whole tool result for a generic placeholder, whereas client code can collapse a bulky result to a one-line extract, leave small results untouched, and time the prune to protect a cached prompt prefix. On models that run a preserved thinking check, these client-side edits can get the next request rejected.